**When a proxy can't strip or rewrite gateway headers**

A proxy can remove the Claude apps gateway's custom headers to keep them from the provider, but not on upstreams that sign requests with AWS SigV4. For Amazon Bedrock or Claude Platform on AWS upstreams signing that way, the proxy has to pass the headers through unchanged, because the signature covers them. This applies to whatever you list in that upstream's `headers:` map, a setting supported once all replicas run Claude Code v2.1.277 or later.